Running `/goal` with no arguments in Claude Code can report on a finished goal as well as an active one. If no goal is active but one was achieved earlier in the session, or ended by its own stop rule (a clause such as `or stop after 20 turns`), the status in your terminal shows that goal's condition. It also shows how the goal ended, along with its duration, turn count and output tokens.